An accountant catching up on an old customer payment agrees to adjust its dollar value to the invoice amount, and the change comes back with an error about a "locked period". According to the tres-invoice-bill-matching skill in the TRES Finance plugin for Claude Code, this means the accounting period containing the transaction is closed. The skill tells Claude to surface that to the user and not try to force the change.

The call involved is the TRES mutation `setManualFiatValue`, which runs only if the user opted in:

```graphql
mutation AlignFiat($id: String!, $newFiatValue: String!, $currency: String) {
  setManualFiatValue(id: $id, newFiatValue: $newFiatValue, currency: $currency) { success }
}
```

It takes the sub-transaction ID as `id`, the invoice or bill's `origAmount` as a string in `newFiatValue` (for example `"123.45"`), and `currency: "usd"`.